You entered only the beginning of a JWT subject on a federation rule, and workloads with longer subjects are refused Claude API tokens. The likely cause is a missing asterisk. In Workload Identity Federation, matching by prefix requires the value to end in `*`; without it, a value like `system:serviceaccount:prod:worker` must equal the subject exactly. The matcher in question is `subject_prefix`. Logic more complex than exact or prefix comparison belongs in `condition`, as a Common Expression Language (CEL) expression.